**New here. Should I get the Claude Enterprise MCP tunnel installed first and deal with the corporate forward proxy afterward?**

Reverse the order. For a new install, do the forward proxy preparation before you start the Helm setup or the Docker Compose setup. If you haven't written this install's own files yet, skip the step that sets the proxy's address in `HTTPS_PROXY` for now.

Things differ if the files already exist, as they do for a running stack or after a failed setup. Have them at hand: `values.yaml` on Helm, or both `docker-compose.yaml` and `.env` on Docker Compose. The proxy's address then goes into `values.yaml` or `docker-compose.yaml`.